A security architect at a manufacturer already gets triaged alerts about misbehaving agents and wonders what comes next. Anthropic's Zero Trust for AI agents guide describes two higher tiers of automated response. Enterprise adds automatic containment for high-confidence threats: suspicious agent sessions are terminated and credentials are revoked pending investigation. Advanced moves to orchestrated response playbooks with graduated escalation. At that tier the organization deploys SOAR capabilities for automated investigation and response, scales each response to the severity of the threat, and coordinates containment across multiple systems. The guide says most organizations should aim for Enterprise, with Advanced suited to settings such as highly regulated industries or national security applications.